**Xvfb in a computer use setup**

Xvfb, short for X Virtual Framebuffer, is the typical technology for providing the display that Claude interacts with through Claude Platform's computer use tool (`computer_toolset_20260801`). It belongs to the first implementation step, setting up the computing environment. Xvfb is the common choice and not a requirement: similar technology also works. Creating a virtual display is itself one of two options, since you can instead connect to a display that already exists. In both cases the environment is under your control, and your application runs each action there.